**Design note: bounding and caching advisor calls in a long conversation**

*Context.* Our service uses the advisor tool (`advisor_20260301`) on the Claude API's beta Messages endpoint, `POST /v1/messages`, and expects several advisor calls per conversation. The worker model is the model that sees the advisor's advice text.

*Decision 1: set the tool's `max_tokens` to 4096.* This field bounds one advisor call, and the bound covers thinking plus text rather than text alone. Values start at a minimum of 1024, so an early proposal of 512 was out of range.

The alternative was to omit the field. In that case the advisor model's default output cap applies, and the API sends the advisor no budget. We prefer an explicit value because the API then passes the remaining-token budget to the advisor, which shapes its output toward the cap.

*Decision 2: monitor for truncation.* A call can still reach the cap. When it does, the returned block, either `advisor_result` or `advisor_redacted_result`, carries `stop_reason='max_tokens'`. A truncation note is also appended to the advice text that the worker model sees. In redacted mode the note is inside the encrypted blob, so our monitoring reads `stop_reason` on the block instead of searching the text.

*Decision 3: turn on `caching`.* The advisor's prompt goes uncached unless the tool's `caching` field is set. It accepts a `BetaCacheControlEphemeral` value and is distinct from the tool's `cache_control` field. Once it is set, every advisor call writes a cache entry at the chosen TTL (time to live), and subsequent calls within that conversation read the stable prefix. Our repeated calls match that pattern.